**What decides whether Entra gives me v1.0 or v2.0 tokens for the Claude API, and how can I tell which I have?**

The deciding setting is on the audience app registration, the registration in your Microsoft Entra tenant that represents the Claude API for Workload Identity Federation. With `api.requestedAccessTokenVersion: 2`, Entra issues v2.0 tokens. If you reuse an existing registration where `requestedAccessTokenVersion` is left unset, you receive v1.0 tokens. To see which applies, decode a sample token and read its `ver` claim. A value of `1.0` means your Anthropic configuration needs the v1.0 values for the issuer URL, the wizard's **Token issuer** selection, the audience and the client ID claim name.